A message in the engineering chat alarms Wei, a mobile app developer: a colleague says Anthropic retired "the phone thing" and suggests the team stop depending on remote access in its coding tool.

The colleague has mixed up two features. The one that was retired is Dispatch in Claude Cowork, a limited beta feature that let a person message Claude from a phone and have it work on their computer. Remote Control for Claude Code isn't affected by this change, so Wei's team has no reason to drop it because of the retirement.

Teammates who also used Dispatch do have something to handle. For at least 30 days after their notice appeared, they can copy or download their Dispatch data in Claude Desktop under Settings > Desktop app, depending on plan and organization restrictions.